Picture a CLI that checks the format of its token locally before making any request. In Claude Managed Agents, a vault `environment_variable` credential gives the agent's shell an opaque placeholder, and such a CLI can refuse it. The vault is also the wrong fit if the sandbox is self-hosted (env-var credentials are not yet supported there), if the secret may never leave your infrastructure, or if the call depends on binaries on your host. In each of these situations, keep the secret host-side and expose the call to the agent as a custom tool.